**Running the same Claude job every day without starting it by hand**

Some jobs come back on a fixed rhythm: reviewing code each day, auditing dependencies or checking them for updates, or assembling a morning briefing from a calendar and an inbox. A developer who wants Claude to handle these without opening a session each time can choose a time and a frequency and let a fresh session begin on its own. In Claude Code Desktop, the feature that does this is called scheduled tasks.